The report produced by Claude Code's `claude plugin eval` holds the detail behind the summary table. For every run it lists each grader's verdict along with an explanation. Graders of type `llm`, which a judge model scores, get two more items: the judge's votes and the excerpt that it judged. Open the report from the `Published:` URL, or from the `Report:` path when no `Published:` line appears.